A code like "E11" or "E11.3" cannot be billed, because HIPAA compliance requires a fully specified code with maximum detail. These shorter codes only group other codes and are called category headers. Length rules differ by code set: inpatient procedure codes in ICD-10-PCS are exactly 7 alphanumeric characters, while diagnosis codes in ICD-10-CM run from 3 to 7. Both code sets are available in Claude through the ICD-10 connector.